**`globalThis.console` and the `logger` option**

`globalThis.console` receives the Anthropic TypeScript SDK's log messages unless you choose otherwise. As the default logger it prints headers and bodies, with one limitation on Node.js and Bun: nested values are shortened, so `messages` is displayed as `[Array]`. To send logs elsewhere, set the `logger` client option. Most logging libraries are supported, among them pino, winston, bunyan, consola, signale and @std/log.

```typescript
import pino from "pino";

const logger = pino({ level: "debug" });
const client = new Anthropic({
  logger: logger.child({ name: "Anthropic" }),
  logLevel: "debug"
});
```

Some loggers, pino included, print only the message text.